The finance head of a tour agency is nervous about letting a chat assistant charge cards and reserve slots. If it gets a booking or an amount wrong, the damage goes past an awkward reply.

Diego Chahuán, co-founder of the Chilean startup Vambe, raised the same point when explaining why Vambe chose Claude. "The main difference was function calling reliability," he said in the Claude Platform case study. Function calling means the model executes an action rather than only replying. In his words, when a model misunderstands a function call or executes it incorrectly, "it doesn't just break the conversation—it costs the customer money or damages their reputation. Claude got this right far more consistently than other models." Chahuán dated the improvement Vambe saw in function calling to its first trial of Sonnet 3.5.